**Q: I've been reading through the Claude for Manufacturing plugin, and it looks as if plant-specific settings all come from onboarding rather than being baked into each skill. Is that the design?**

That is the design. The onboarding skill states it this way: "Every configurable value in this plugin has its home here, and no skill hard-codes one." Nine other skills read what onboarding produces. The values it captures include the plant's vocabulary, sites, capability, machining data, standards, templates and commercial rates. A change to one of them goes back through onboarding, which is used when someone says "update our labour rate," "change our margin" or "reconfigure," among other phrases.